**Checklist before using per-message effort on Amazon Bedrock**

*An engineer preparing a pull request:* I want Claude to switch effort partway through a conversation on `bedrock-runtime`. What must be in place before I ship?

Per-message effort is in beta. You set it in an InvokeModel request by placing `output_config.effort` on a message with `role: "system"`. Two more conditions apply, and both are needed:

- The request sends the `mid-conversation-output-config-2026-07-01` beta.
- The model supports per-message effort on Amazon Bedrock (`bedrock-runtime`).

When one of them is missing, the request can come back as a 400 error reading `messages.N.output_config: Extra inputs are not permitted`. The `N` is the index of the `system` message in `messages`, which tells you which entry triggered it. If you see that error, check both the beta and the model.